**`--sparse` on `claude plugin marketplace add`**

`--sparse <paths...>` is a flag of Claude Code's `claude plugin marketplace add` command. It limits the git checkout to the directories you list, and it is intended for plugin marketplaces kept in monorepos. The flag works only when the marketplace has a `github` or `git` source type, meaning Claude Code clones a repository. It doesn't apply to `url`, `directory`, or `file` marketplaces.

```bash
claude plugin marketplace add <source> --sparse <paths...>
```